The `open_telemetry` client option holds the OpenTelemetry tracing configuration of the Anthropic Python SDK. It accepts two kinds of value. One is a dict with keys such as `tracer_provider` (the OpenTelemetry provider to use), `traces` (which holds `content_mode`) and `conversation_id`. The other is `False`, which turns spans off for that client.

```python
from anthropic import Anthropic
from opentelemetry.sdk.trace import TracerProvider

provider = TracerProvider()

client = Anthropic(
    open_telemetry={"tracer_provider": provider, "traces": {"content_mode": "content"}}
)
quiet_client = Anthropic(open_telemetry=False)
```